The "Share" button in the upper right corner of a Claude chat begins the process of creating a shareable link. Clicking it opens a pop-out that contains a second "Share" button, and clicking that one creates the link. From then on, anyone with the link can view the chat snapshot. Team and Enterprise plans are an exception: their users can't share chats publicly and by default share only within the same organization, though an admin can permit invitations to specific people outside it.